Olu builds an agent for a video rendering service whose jobs take a long time. He wants a tool to report "still working" and deliver its result later, and he needs to know which Claude models accept that. The Anthropic Terraform provider's `anthropic_models` data source reports it per model in `capabilities.async_tools`.

That attribute tells whether the model accepts async tools, which covers three things: the `wait_20261101` tool, a `tool_result` whose `status` is `running`, and later results for the same tool call. It contains a Boolean named `supported`. When `supported` is false, a request that uses any of the three gets a 400 from that model.

Olu therefore looks through the data source's `items` list and picks a model whose `capabilities.async_tools.supported` is true before sending any result marked `running`.